A pending request in background compaction, the Claude API beta (`compact-2026-09-04`) that builds a summary while the conversation proceeds, places three obligations on the application. First, every new turn is added to the end of the full history. Second, messages already in the history are left exactly as they are. Third, another compaction request may begin only after the current one has either been swapped into the history or failed.